**Claude Code: understanding unfamiliar code**

Claude Code, Anthropic's coding agent, explains how a module, function or subsystem works, which is useful before changing inherited code or reviewing an unfamiliar area. A typical prompt:

```
> walk me through how the payment retry logic works
```

It locates the relevant files, reads the implementation, and describes the control flow in plain language. The explanation covers entry points, decision branches, edge cases, and how the code connects to the rest of the system. Follow-up questions such as "where does X get set" go deeper.